**Requests and responses compared: two type styles in the Anthropic Go SDK**

Code that builds a Claude API request in Go looks different from code that reads the reply, because the Anthropic Go SDK models the two directions differently.

| Concern | Request parameters | Response structs |
| --- | --- | --- |
| Optional primitive | Mostly `param.Opt[T]`, set with a constructor such as `anthropic.Int(1)` | A plain value, never a pointer or wrapper |
| Presence check | `param.IsOmitted()` on an `omitzero` field | `.Valid()` on the matching member of the struct's `JSON` field |
| Union of objects | One `Of`-prefixed field per variant, and only one can be non-zero | One flattened struct with all possible fields of every object variant |

The `JSON` field is what makes plain values workable. It carries one `respjson.Field` of metadata per property, and a check such as `res.JSON.Name.Valid()` is true only for a property that arrived, was non-`null` and unmarshaled successfully. Otherwise `res.Name` is its zero value, `""`.

A union is a value that can be one of several variants. To get a specific variant from a response union, call its `.AsFooVariant()` method (`Foo` stands for the variant's name) or, if the union has it, `.AsAny()`. Message content is read this way, where `message` is the result of `client.Messages.New()`:

```go
for _, block := range message.Content {
	if textBlock, ok := block.AsAny().(anthropic.TextBlock); ok {
		fmt.Println(textBlock.Text)
	}
}
```

The `Of` prefix appears on both sides with different jobs. In a request union it marks every variant. In a response union it marks primitive values: those fields sit next to the object properties and carry the tag `json:"...,inline"`.